For every wedding it books, an event-planning platform clones its assistant just to change the instructions, and the account now holds hundreds of near-identical copies.

The clones are unnecessary in Claude Managed Agents (beta, header `anthropic-beta: managed-agents-2026-04-01`). When creating a session, the developer can pass the `agent` field in its `agent_with_overrides` form, which gives session-local overrides of `model`, `system`, `tools`, `mcp_servers` and `skills`:

```json
{
  "agent": {
    "type": "agent_with_overrides",
    "id": "agent_abc123",
    "system": "Plan an outdoor reception for 120 guests."
  },
  "environment_id": "env_abc123"
}
```

A `version` can be added to the object, but it is optional. This form is the only place on a CreateSession request where those five fields belong. Outside it, `model`, `system`, `tools`, `mcp_servers` and `skills` live on the agent, set as top-level fields when the agent is created, and not on the session request.